**Q: I always thought `idle` meant a Claude Managed Agents session was ready for input. Are there exceptions I should handle in code?**

There are two in Claude Managed Agents (beta), and each makes a `user.message` return 400:

1. **`idle` with `requires_action`.** Tool calls are waiting on your client. Answer each waiting call, then send your message. With async tools, the message is usually accepted anyway, but "usually" is not a guarantee.
2. **`idle` with `budget_reached`.** The session has hit its budget. Raise or remove the budget, then send. The amount is in cents, so "500" is $5.

Branch on which of these the session reports before posting. This matters even for a message asking the agent to stop or continue its workflow runs, since that is an ordinary `user.message` too.